A project may need to investigate errors in production, group similar issues into patterns, or track releases by matching deploys against the errors that appear. The MCP server guide in the claude-code-setup plugin's claude-automation-recommender skill treats each of those needs, along with `@sentry/*` packages among a project's dependencies, as a reason to suggest one server. That server is Sentry MCP, which the guide labels "Error tracking and debugging". MCP, the Model Context Protocol, is how such servers link Claude to outside services.